**Exits and extra signals under `--defer-shutdown-max-min`**

`--defer-shutdown-max-min <n>` puts a Claude Code self-hosted runner into a deferred shutdown after the first signal, and three rules govern how that ends. The runner exits 0 as soon as no sessions remain on it, whatever the stage. A second signal during the first two stages, the `n` minutes or the post-release grace that follows them, starts the drain (the graceful shutdown) immediately. After a drain has begun, the next signal force-exits the runner. The flag needs Claude Code v2.1.238 or later, and self-hosted environments are in public beta on Team and Enterprise plans.